Dmitri is setting up an HTTP client at a shipping insurer to see who has access to a Claude project. The form asks him which headers to send, and he is unsure whether `x-api-key` must be filled in.

For the Claude Compliance API's List project collaborators endpoint, `GET /v1/compliance/apps/projects/{project_id}/collaborators`, two headers are defined. `anthropic-version` is a string header that the endpoint takes, and `x-api-key` is marked optional. Anthropic's example request leaves out `x-api-key` and authenticates with a bearer token read from the environment variable `ANTHROPIC_COMPLIANCE_API_KEY`:

```
anthropic-version: 2026-10-21
Authorization: Bearer $ANTHROPIC_COMPLIANCE_API_KEY
```

Dmitri can mirror that example. He sets `anthropic-version` to `2026-10-21`, puts his Compliance API key after the word `Bearer` in the `Authorization` header, and leaves the optional `x-api-key` header unset.